# Troubleshooting: a federation issuer update fails in the Claude API

These entries cover failed calls to Update Federation Issuer (`POST /v1/organizations/federation_issuers/{federation_issuer_id}`), which edits an external OIDC identity provider that an organization has registered.

**HTTP 400 on an archived issuer.** Once an issuer is archived, it can no longer be updated. Create a new issuer in its place.

**HTTP 409 after a rename.** The `name` you sent is already in use. An issuer's name is a slug that must be unique within the organization. Choose another value of 1 to 255 characters made of lowercase letters, digits and hyphens.

**HTTP 403 with a specific error code.** Look at `error.details.error_code` in the response body. This endpoint can return `sandbox_egress_restricted` there with status 403. The general HTTP errors of the Claude API can also occur, as they can on any method.

**A new `issuer_url` is rejected.** Check whether the URL belongs to a well-known shared platform. That change is refused for as long as any live rule under the issuer would not constrain tenant identity.

**`jwks_polling_disabled: true` is rejected.** Pausing JWKS polling is something the system does automatically. The parameter exists to re-enable polling after such a pause, so it accepts `false` and refuses `true`.

**The update is blocked and the issuer backs a rule with another scope.** Review the scopes of the federation rules that the issuer backs. If one has a scope other than `workspace:developer` or `workspace:inference`, you may need a Console session to update the issuer.